**Q: What is fast mode on the Claude API for, and where does it belong in my priorities? Our app writes lengthy release notes.**

Fast mode gives you faster output at a higher price. For a workload whose wait is long visible output, it is a second-stage lever. The first stage is producing less text: give the response a defined output shape, use structured outputs, and remove commentary between tool calls. After that, look at making the remaining output arrive faster, which means either paying more with fast mode or changing the model. Keep fast mode on your list of options, marked as costing more, and measure it on your workload. While shortening, confirm that the shape hasn't cut content the release notes need.